**Q: I maintain an older Python codebase and need to know how far to upgrade the Anthropic SDK. We want aiohttp, control over redirects, and file uploads. Did those land together?**

No, the Anthropic Python SDK's client gained them in three different releases during mid-2025:

- The `follow_redirects` request option was added in version 0.53.0 on 2025-06-09.
- Support for aiohttp was added in version 0.55.0 on 2025-06-23.
- Support for file upload requests was added in version 0.61.0 on 2025-08-05.

File upload requests came last, so they set your minimum. Version 0.61.0 is the earliest release of the Python SDK whose client includes all three features, while 0.55.0 covers only `follow_redirects` and aiohttp.